**Whose advertising cookies show up on anthropic.com and claude.ai? I spotted _fbp and wondered who else is there.**

`_fbp` belongs to Facebook and lasts 90 days; Facebook's other cookie, `_fbc`, lasts 2 years. On .anthropic.com and claude.ai they are joined by Reddit's `_rdt_uuid` and `_rdt_cid`, each lasting 1 year, and TikTok's `_ttclid`, lasting 90 days. Across Anthropic's websites, every listed Marketing cookie is a third-party cookie whose purpose is targeted marketing, and the six companies behind them are Google, Facebook, Reddit, TikTok, Twitter and Microsoft. Marketing cookies are not necessary to deliver Anthropic's Services.